**Who starts the action in an MCP setup**

In an application that connects Claude to a Model Context Protocol (MCP) server, three parties can start an action: the model, the application code and the user. MCP gives each party its own kind of server building block, called a primitive. When Claude makes the call, the primitive involved is a tool. When the app's code pulls in data, it is a resource. When the user launches a predefined workflow, it is a prompt. Those three, tools, resources and prompts, are the core server primitives.